Getting output from Claude Opus 5.5 that fits one's own work depends partly on what Claude can reach. If all it has is pasted text, it works from that text alone; with access to files and systems, it can retrieve what the task calls for. That access comes through connectors, and Anthropic's November 12, 2026 guide to Opus 5.5 for knowledge work ranks setting them up among the most useful steps. One condition applies to Team and Enterprise plans, where an owner has to enable a connector before members can use it.